**Sonnet 5.6 reasons between tool calls for us on Azure-hosted Foundry. Same version number, so Opus 5.6 should as well, right?**

A matching version number doesn't carry over here. On Microsoft Foundry (hosted on Azure), interleaved thinking is Available through the Messages API for Claude Sonnet 5.6, but Claude Opus 5.6 is not listed at all.

Within Microsoft Foundry, Claude Opus 5.6 appears for this feature only under the other hosting option, Microsoft Foundry (hosted on Anthropic), where it is Available. If you need an Opus model with interleaved thinking and have to remain on Azure hosting, the listed choices are Claude Opus 5.5, Claude Opus 5 and Claude Opus 4.8.